A request to set up a Slack channel through the Claude Tag API can fail halfway. Setting up the channel comes first and applying its settings comes second, so an error in the settings step arrives after the channel was already set up. These failures are called channel setup errors. To identify the new channel after one of them, read `error.details.slack_channel_id` in the response. The API is in beta and is available only to Claude Enterprise organizations.